An internal-tools developer at a logistics firm, Olu has a wish list for his assistant app: suggest document names as staff type, open a file's contents, pull a shipment row from the database, and show the current configuration values. He wonders whether four features mean four designs.

All four only read data, so resources in a Model Context Protocol (MCP) server fit each one. Resources are read-only endpoints addressed by URI, and they are ideal for providing autocomplete data like document lists, fetching file contents or database records, exposing configuration data, and serving any other read-only information a client needs.

Olu can use a direct resource with a fixed URI, such as `docs://documents`, for the name list, and a templated one, such as `docs://documents/{doc_id}`, to fetch a single item.